A debate-prep app for university teams gathers evidence on each motion. Its backend takes the top fifteen search hits, downloads every page and hands Claude the pile, most of which turns out to be off topic.

Claude Platform offers a pattern called cite-then-fetch that lets Claude choose what to read. It combines the web search tool and the web fetch tool:

```json
{
  "tools": [
    { "type": "web_search_20260209", "name": "web_search" },
    { "type": "web_fetch_20260209", "name": "web_fetch" }
  ]
}
```

Search produces candidate URLs with snippets. Claude inspects those snippets, selects the two or three results that actually look relevant, and fetches the full content of those alone. Nothing has to be downloaded upfront, and the pages Claude does retrieve arrive complete, so it can cite particular passages for the debaters.